The refund-denial example for the ticket-deflector skill, in Anthropic's Small Business plugin, lays out a sequence that begins once the business owner forwards a customer's email. Claude looks up the transaction in PayPal, finds the contact in HubSpot and checks policy. It then drafts a reply for the owner to review and waits for approval. Because no refund is being issued, the refund approval prompt is skipped. The reply goes out via Gmail, a note is logged in HubSpot, and Claude reports back to the owner.